A value like `CC-4410` assigned to a chat as its cost code can be read without opening the messages, because the Compliance API's List chats reports it just as Get chat messages does. Such labels are set by users in eligible Claude Enterprise organizations on chats outside projects, and local and remote sessions can carry user-set ones as well. On a chat, the current values arrive as key-value pairs, for example `{"cost_code": "CC-4410"}`, in the field named `tags`.